Lucinda, a grant writer, learned to leave notes on a Claude Slides deck by pressing the "Comment" button in the artifact panel's header and tabbing to an object. She tries the same button on a proposal in Claude Docs, and a list of existing comments appears instead.

Nothing is broken. Comment mode, in which the next thing chosen gets a comment, belongs to Claude Slides decks and Claude Design designs, and Claude Docs doesn't use it. In a doc, the header's comment button shows or hides the list of all comments. Adding a comment in a doc uses the doc's own comment shortcut, which the Claude Help Center article "Get started with Claude Docs" gives. The full set of doc keys is in "Claude Docs keyboard shortcuts."